**Booking travel and querying expense records through Claude**

Booking a trip, managing travel and asking questions about spending records can all be done via Claude, according to one Claude marketplace listing. Six kinds of record are named there as open to querying and analysis: transactions, reimbursements, cards, receipts, policies and bookings, with "and more" showing that the list is not complete. The plugin that makes this claim is Navan, which works with a user's Navan financial and travel data.